The "Prompt evaluations" section of Claude with Amazon Bedrock, a Claude Academy course, teaches how to evaluate prompts across six lessons: Prompt evaluation, A typical eval workflow, Generating test datasets, Running the eval, Model based grading and Code based grading. "Eval" here is short for evaluation. The section finishes with the Quiz on prompt evaluations, which is Quiz 2 of 8 in the course and is listed at 5 minutes.